Months ago, a developer at a print-on-demand shop switched on what looked like incremental delivery for the call that turns a customer's request into a typed `Order` object. Replies never arrived any sooner in pieces, and after the upgrade to version 1.x of the `anthropic` Python SDK the call breaks outright.

The argument was `stream=True` on `messages.parse()`, and it never actually streamed. Version 1.x removed `stream` from both `messages.parse()` and `beta.messages.parse()`. The fix depends on the value that was passed:

- `parse(..., stream=False)` simply loses the argument.
- `parse(..., stream=True)` moves to the `messages.stream()` helper, which supports the same structured-output types.

```python
# 0.x
result = client.messages.parse(..., output_format=Order, stream=True)

# 1.x
with client.messages.stream(..., output_format=Order) as stream:
    message = stream.get_final_message()
```

Read `message.parsed_output` only after confirming that `message.stop_reason` is `"end_turn"`.